The advisor reminder is an experimental technique in Anthropic's May 13, 2026 computer use guide, which covers Opus 4.6, Sonnet 4.6, Haiku 4.5 and Claude Opus 4.7. The advisor tool lets the executor model running the loop consult a stronger model, but the executor easily forgets that it exists, especially after many turns without calling it. On sessions longer than about 20 turns without an advisor call, the harness appends a brief reminder that the advisor is available for planning or course-correction moments. Anthropic's reference implementation uses a 20-turn cadence and a one-line hint.